**LetsFG's statements on price and charging**

LetsFG, a plugin in the Claude marketplace that books flights and hotels, makes three statements about prices and charges under the heading "Your money". The price shown is the total the user pays. The user's card is charged only once the booking is confirmed. If a price changes, LetsFG asks the user first.